A scheduler at a wind-farm operator is supposed to read the company's Claude Enterprise security control results once a day. Its local run log disappears whenever the container restarts, so the developer wants another way to see whether the read happened.

Claude Platform already records it. A request to the Compliance API's Security posture endpoint, `GET /v1/compliance/organizations/{organization_id}/security_posture`, records one `compliance_api_accessed` activity when it uses either a key for the parent organization or a key for a single organization on Claude Enterprise.

That recording applies when the request passes the key, scope and version checks and carries no query parameter. In practice, send a valid Compliance Access Key in `x-api-key`, with the `read:compliance_org_data` or `read:org_audit` scope, include `anthropic-version`, and add nothing after the path. The activity appears whether the request succeeds or fails, so it shows an attempt, not a good result.